Starting a new code-review bot on Claude Fable 5.2, a developer is drafting the request wrapper that every feature will share. He wonders whether to deal with declined requests now or wait until one leaves a pull request without a review.

It belongs in the wrapper from the start. New code calling `claude-fable-5-2` on the Claude API should include the server-side `fallbacks` parameter by default. It names a model to take over when a request is refused, and without it a refused request just stops. The fallback model is `claude-opus-4-8`. The parameter goes on the beta messages call with the beta header `server-side-fallback-2026-07-01`. In the Anthropic PHP SDK:

```php
$message = $client->beta->messages->create(
    model: 'claude-fable-5-2',
    maxTokens: 16000,
    messages: [['role' => 'user', 'content' => $diff]],
    fallbacks: [['model' => 'claude-opus-4-8']],
    betas: ['server-side-fallback-2026-07-01'],
);
```